**I thought a credit token was spent the moment I sent it. My continuation attempt got a 400, so the discount is gone, yes?**

Not yet. In fallback credit recovery on the Claude API (beta, header `fallback-credit-2026-07-01`), a 400 error on the continuation, meaning the retry that includes the refused partial response, leads to a second attempt with the same `fallback_credit_token`. That attempt sends the original messages unchanged, with the partial assistant response left off, and the credit can still be redeemed at cache read prices, which differ by model. In Python:

```python
response = client.beta.messages.create(
    model="claude-opus-4-8",
    max_tokens=1024,
    cache_control={"type": "ephemeral"},
    messages=messages,  # original, unchanged
    fallback_credit_token=token,
    betas=["fallback-credit-2026-07-01"],
)
```

The credit is given up only at the tokenless third retry, which is skipped when server tools have run.